**Q: How do I refer to plugins that Claude Code auto-loads from `.claude/skills/` in a marketplace allowlist or blocklist? They aren't from a marketplace.**

Claude Code uses the name `skills-dir` for plugins auto-loaded from `.claude/skills/`, and that name has a matching source value:

```json
{"source": "skills-dir"}
```

This object appears in `strictKnownMarketplaces` and `blockedMarketplaces`, the two policy lists in Claude Code settings, and it is valid only in policy lists. It therefore doesn't serve as a way to register a marketplace, and `skills-dir` is also a reserved name that no marketplace may use as its `name` in `marketplace.json`.